**Q: Isn't US-only routing for the Claude API an all-or-nothing switch for the whole organization?**

That describes the legacy global routing opt-out, an organization-level setting that restricted all requests to US-based infrastructure. Claude Platform's data residency controls replaced it with two mechanisms:

- **Per-request control:** the `inference_geo` parameter takes `"us"` or `"global"` on each API call, on Claude 4.6 and later models.
- **Workspace controls:** in the Claude Console, `default_inference_geo` sets the fallback when a request omits the parameter, and `allowed_inference_geos` restricts which geos may be used. Together they enforce geo policy across all keys in a workspace.

You can now mix geos call by call, or restrict a workspace to `"us"`. On Claude Models on Google Cloud (Anthropic managed), both workspace settings are read-only.